**How do I tell in code that a Claude message thread has been lost, and does the error explain the reason?**

Look at the error code, not just the HTTP status. When the Messages API can't continue a message thread (beta, header `message-threads-2026-08-12`), the continue request returns a 404 whose `error.details.error_code` is `"thread_not_found"`. The response doesn't say why, so expiry, an unstored previous turn and other causes all look the same.

Check `error_code` before you replay the conversation in a new create request. A 404 can also mean an unknown model, which is not a thread error, and resending the history won't fix a wrong model name. Replay only on the thread error code, and handle other 404s separately.